An administrator with the Owner role at a research institute ended a pilot by switching off Claude Science for the organization's Enterprise plan. A week later, a staff member mentions that Claude can still use PubMed and ChEMBL.

This is expected. On Team and Enterprise plans, connectors added with **Claude Science: Life sciences** stay available to members after an Owner turns off **Life sciences** or all of Claude Science. A connector is what lets Claude use an outside service, and the ones these plugins list are PubMed, bioRxiv, Clinical Trials (for ClinicalTrials.gov), and ChEMBL. Taking them away is a separate step: the Owner opens **Organization settings > Connectors** at `https://claude.ai/admin-settings/connectors` and removes the ones members should no longer have.